**Q: `KeyError: 'ref'` in my click code. I thought Claude's browser tool always clicked by element ID?**

References are one of two options. In the browser use tool (`browser_toolset_20260801`), a click's `target` can be an element reference or a viewport coordinate. A reference comes from an earlier `read_page` or `find` result: `type` is `"ref"` and the `ref` key holds a value like `ref_3`. A coordinate target supplies `x` and `y` instead, and your handler most likely received one of those. Branch on `type` first, as this Python stub does:

```python
def click(target):
    if target["type"] == "ref":
        return f"clicked {target['ref']}"
    return f"clicked at ({target['x']}, {target['y']})"
```

Swap the return strings for real clicks, keeping both branches.